Owen's team reaches Claude through their Amazon credentials. He found a command for removing a finished bulk job, but it points at `api.anthropic.com` and uses an API key as a bearer token, which isn't how his setup authenticates.

On Claude Platform on AWS, a Message Batch is deleted with a request to a regional host, signed with SigV4 through curl's `--aws-sigv4` option:

```bash
curl https://aws-external-anthropic.$AWS_REGION.api.aws/v1/messages/batches/$MESSAGE_BATCH_ID \
    -X DELETE \
    -H 'anthropic-version: 2026-10-21' \
    --aws-sigv4 "aws:amz:$AWS_REGION:aws-external-anthropic" \
    --user "$AWS_ACCESS_KEY_ID:$AWS_SECRET_ACCESS_KEY" \
    -H "x-amz-security-token: $AWS_SESSION_TOKEN" \
    -H "anthropic-workspace-id: $ANTHROPIC_AWS_WORKSPACE_ID"
```

The region appears in both the hostname and the signing string. His access key ID and secret go in `--user`, the session token goes in `x-amz-security-token`, and the workspace ID goes in the `anthropic-workspace-id` header. The batch must have finished processing, and one still in progress must be canceled before deletion.